A comic-book lettering agent on `claude-haiku-5-5` loops until it sees `end_turn` and re-sends on everything else. Its developer wants a clear rule for when to continue and when to stop.

With the advisor tool (beta, Messages API, header `advisor-tool-2026-03-01`), where an executor model consults a server-side advisor model, only two stop reasons continue the loop. On `pause_turn`, a server tool is pending: append the assistant content unchanged and send again with the same advisor tool and header. On `tool_use`, run your client tools. Anything else exits, including `end_turn` and a `max_tokens` stop that needs separate handling. A cap of 10 turns bounds this Python loop:

```python
MAX_TURNS = 10

for turn in range(1, MAX_TURNS + 1):
    response = client.beta.messages.create(
        model="claude-haiku-5-5",
        max_tokens=4096,
        betas=["advisor-tool-2026-03-01"],
        tools=tools,
        messages=messages,
    )
    messages.append({"role": "assistant", "content": response.content})
    if response.stop_reason == "pause_turn":
        continue
    if response.stop_reason != "tool_use":
        break
    results = run_your_tools(response.content)
    if results:
        messages.append({"role": "user", "content": results})
```

`run_your_tools` is your own dispatcher, returning one `tool_result` block per `tool_use` block.